**Troubleshooting the EFS whole-application setup on Claude Platform**

These entries cover Enterprise Frontier Safeguards (EFS) when a single user profile serves your whole application.

**The Claude Console never asked about my end users.**
That can happen, since the Console only might ask when you create a workspace with EFS on or turn EFS on for it. If your application has no approved profile, create an `application` user profile and ask for EFS approval of it. Turning on EFS through the Admin API leads to the same remedy.

**I answered No in the Console and can't find the profile ID.**
A **No** answer with EFS selected creates the profile or selects one. Its ID is on the Console's **User profiles** page, where you can copy it. The profile is marked as non-promptable, which is expected on this branch. After copying the ID, wait for Anthropic's approval.

**Setup left me with two profiles.**
Only one profile approved for the whole application is needed. If one of them already carried that approval, continue with it regardless of the new one.

**I'm still waiting for approval.**
Follow up with your Anthropic account team, which is also where approval requests go. If no account team is assigned to you, contact the Anthropic sales team through https://claude.com/contact-sales.

**The profile is approved, and I want to confirm that the setup works.**
Send test requests before you let real traffic through. Then inspect your bucket and check that new objects have appeared.